A web search in a Claude chat unfolds in three stages on supported models such as Opus 5.5, Sonnet 5.5 and Haiku 5.5:

1. An indicator shows that Claude is searching the web.
2. Claude processes multiple sources to find relevant content.
3. Claude gives a conversational response.

That response contains direct citations to sources, source links for further reading, and relevant quotes when they are appropriate.